Endpoints of the Claude Tag API give identical responses whether read-only mode is on or off. That holds for every endpoint of the API, which is in beta and available to Claude Enterprise organizations only. Read-only mode is the organization setting that limits manual Claude Tag changes in claude.ai and Slack, and it places no restriction on calls from a pipeline's scripts or Terraform configuration.